Legal research assistance from Claude covers rapid analysis of case law, statutes, and legal commentary in large volumes. Within that material, Claude can identify relevant precedents, extract key legal principles, and summarize complex legal arguments. The capability can significantly speed up the research process, leaving legal professionals free to concentrate on higher-level analysis and strategy development.